**Telling the remote approver how to answer**

Someone approving a Claude Code tool call from a chat app has to echo the request's ID, and the terminal dialog never shows it, so the outgoing message must contain it exactly as issued. A typical message names the tool, shows its arguments and ends with the reply format:

```ts
send(
  `Claude wants to run ${params.tool_name}: ${params.description}\n` +
  `${params.input_preview}\n\n` +
  `Reply "yes ${params.request_id}" or "no ${params.request_id}"`,
)
```

Here `send()` posts to the platform. The `description` and `input_preview` values are untrusted. This TypeScript lives in a channel's `notifications/claude/channel/permission_request` handler; channels are a research preview that Team and Enterprise organizations enable explicitly.